**Resume attempt died mid-stream. Fall back to a "continue from where you left off" prompt?**

No. If the failed request sent a resumption token, it has its own recovery step under Resumable Messages, a beta feature of the Claude Messages API: send that request again with the same token. A resumption token is what the `message_delta` event can carry when a stream on a request with Resumable Messages enabled ends at `max_tokens` or the server timeout. To make this retry possible, keep both the token and the resuming request around until the resumed stream completes, so they're available if the stream fails.